**Reusing one agent across repos and teams:** will my GitHub secrets be baked into the Claude Managed Agents agent definition? And can a single token cover everything?

No on both counts. The agent only declares the GitHub MCP server, and both credentials arrive at session creation. The GitHub MCP OAuth credential sits in a vault that you list in `vault_ids`. The repo clone token goes in the repository resource's `authorization_token`. They do different jobs: the clone token authenticates git access such as pushing a branch, and it does not authenticate the MCP server.

```python
# Python SDK
import os

session = client.beta.sessions.create(
    agent=agent.id,
    environment_id=env_id,
    vault_ids=[vault_id],  # GitHub MCP OAuth credential
    resources=[{
        "type": "github_repository",
        "url": "https://github.com/owner/repo",
        "authorization_token": os.environ["GITHUB_TOKEN"],  # clone token
    }],
)
```